**Q: New to this. What is Claude Tag, and how does a team like Firecrawl actually talk to it?**

Claude Tag is Anthropic's agent for team channels. At Firecrawl, a software startup that helps users bring live web information into their AI tools, people use it by tagging Claude into the Slack threads where their work is already happening.

Once tagged, Claude Tag reads the whole thread and then posts its work back into that same thread. Because the work lands in a shared conversation, the rest of the team can see it and steer it. Firecrawl cofounder Eric Ciarla described it this way in Anthropic's case study: “Claude posts its investigations and progress as an agent in the thread, which helps people see what it did and what still needs review.”